**Two teams here wrap the same flaky MCP server. Their self-hosted workers report hangs at very different times. Can the SDK language explain that?**

It can, if neither MCP client has a timeout. In Claude Managed Agents (beta), a hung call to a wrapped MCP server then becomes an error tool result only when a backstop fires, and both the mechanism and the delay depend on the SDK:

| SDK | Backstop | Fires after |
| --- | --- | --- |
| TypeScript | The MCP SDK's default request timeout | About a minute |
| Python | The worker's tool call limit | 325 seconds |
| Go | The worker's tool call limit | 325 seconds |

A TypeScript team therefore sees the error minutes before a Python or Go team does. Each team can avoid waiting for its backstop by setting a timeout on its MCP client.